Halfway through a conversation with Claude about a budget spreadsheet, a junior accountant realizes he needs to learn more about data analysis. He has ten minutes today, perhaps a weekend later, and he would like a credential eventually. What can he look for without opening another site?

If his organization's Coursera catalog is linked through the Coursera connector for Claude, he can discover five kinds of learning content inside that same conversation: courses, short videos, hands-on projects, learning paths and certificates. A short video suits the ten minutes, a hands-on project suits the weekend, and a certificate matches the longer goal. The marketplace listing describes this discovery as instant, and the connector's tools include `search_courses`, `search_videos` and `search_hands_on_learning`.